A new connect token for a Claude Enterprise MCP tunnel, the credential that the tunnel client reads at startup, is shown once. The Owner (Owner or Primary Owner) who creates it in claude.ai sends it through a secrets manager to whoever operates the tunnel stack. That person then records the date the token expires and switches each install that still uses the old token.